**Q: If I forget an allowance under `limited` networking, Claude Managed Agents will just throw an error up front and tell me, yes?**

Only in one of these two cases.

**MCP servers fail at creation.** When the agent declares MCP servers and the environment has neither `allow_mcp_servers: true` nor every server's domain in `allowed_hosts`, session creation fails with a 400 that names the blocked hosts.

**Web tools come back empty.** When `web_search` or `web_fetch` is enabled and `allowed_hosts` lists no hosts, those tools return no page or search result. You find out from the missing results during the run.

So a successful `sessions.create()` doesn't show that web access works. List the sites the web tools must reach in `allowed_hosts` before starting.